**Scope of Claude's Data plugin: SQL only, right?**

Not only SQL. The Data plugin for Claude, listed in the Claude plugin marketplace, covers four areas: SQL best practices across dialects, statistical analysis, data profiling (examining a dataset's shape and quality), and pre-delivery validation, which means checking an analysis before it reaches its audience. The stated aim goes past query writing, too. The plugin is meant to turn raw data into clear stories for stakeholders, and it builds visualizations and dashboards alongside the SQL that it writes.